**Trimming the browser toolset too far**

Switching off every member leaves nothing to call, and the Claude API refuses such a request with `invalid_request_error` before Claude runs. It does the same for a key that names no member, or for a member setting other than `enabled` or `defer_loading`. These limits govern the `configs` object of the browser use tool. Disabling a single member by its real name is accepted:

```json
{
  "type": "browser_toolset_20260801",
  "configs": { "zoom": { "enabled": false } }
}
```